SpotDraft's plugin for Claude covers actions on contracts as well as lookups. Its Claude marketplace listing states that, with SpotDraft connected, Claude can "kick off approvals or send contracts out for signature." Among the tools the plugin lists is `create_contract_approvals`, alongside `get_contract_approvals`.